Claude Code includes a built-in client for MCP, the Model Context Protocol. Because the client is part of Claude Code itself, a developer can connect MCP servers to it, and each connected server expands what Claude Code is able to do. The practical use of the client is customization: by choosing which servers to connect, a developer shapes Claude Code around a particular development workflow.